To fit Claude API span content to what your observability platform accepts, give a size in bytes when you create the OpenTelemetry telemetry destination through the Admin API. A destination is the OTLP endpoint, with its authentication, that receives the spans. In Java and PHP that size goes in `traces.maxContentBytes`. C# and Go developers set `Traces.MaxContentBytes`. In the request itself, the field's name is `traces.max_content_bytes`.